`executor.shutdown(wait=False, cancel_futures=True)` is one step of the cleanup when a Python loop for async tools on the Claude Messages API exits. In the `finally` block, collect finished calls, give each still-running call a failed result, signal the stop, shut down the executor and add the results to `messages`. No request goes out. The results matter if the conversation is sent again later, so save `messages` even after a failure.

```python
try:
    run_loop()
finally:
    unsent = take_finished(0)  # your helper: final results of finished calls
    for tool_use_id in running:
        unsent.append({"type": "tool_result", "tool_use_id": tool_use_id, "status": "failed",
                       "content": "This tool call was stopped before it finished. Its outcome is unknown."})
    stop.set()  # a threading.Event that the work watches
    executor.shutdown(wait=False, cancel_futures=True)
    if unsent:
        add_results(unsent)  # your helper: put results in messages
```